The Anthropic sales team is the contact for questions about branding compliance in products that integrate Claude Managed Agents (beta). Partners reach the team at https://www.anthropic.com/contact-sales. A typical question would be whether a planned label or visual design fits the guidelines, which allow names like "Claude Agent" and disallow names like "Claude Cowork".